# Thinking in the Claude beta Messages API

The Messages endpoint, `POST /v1/messages`, takes a `thinking` setting whose beta type is `BetaThinkingConfigParam`. It is a union of four variants: `BetaThinkingConfigEnabled`, `BetaThinkingConfigDisabled`, `BetaThinkingConfigBetweenTools` and `BetaThinkingConfigAdaptive`. Support varies by model. The model determines which `type` values a request may use, and it also determines what happens when `thinking` is left out.

Two of the variants differ in who sets the amount of thinking. Under `{"type": "adaptive"}`, Claude decides when to think and how much. Under `{"type": "enabled"}`, known as manual extended thinking, the developer supplies `budget_tokens`, and the value must be at least 1,024:

```json
{"type": "enabled", "budget_tokens": 1024}
```

Thinking tokens count toward the request's `max_tokens` limit.

## Sending thinking blocks back

A request can send thinking blocks back in `messages`, and those blocks face a conversation check. A block fails the check in two cases: it was created in a different conversation, or the messages before it have changed since it was created.

The controls for this situation are called block binding and are held in `BetaThinkingBlockBinding`. All of its fields are optional, so an empty object selects every default.

The outcome of a failed check is described by `BetaThinkingPrefixMismatchBehavior`, which has two values. With `"error"`, the default, the request fails with a 400 error. With `"drop_block"`, the failing blocks are removed and the request goes ahead, at the cost that the model no longer sees the reasoning that was dropped.